Reaching the Claude Tag spend limit, the organization's monthly cap on usage, makes Claude stop. Claude tells the requester in the Slack thread that it couldn't finish. The requester's next step is to ask an admin to raise the limit, and the admin does that on the usage page at `claude.ai/admin-settings/usage/claude-tag`.